**`/v1/sessions/$SESSION_ID/events/stream` in Claude Managed Agents**

The path `/v1/sessions/$SESSION_ID/events/stream` returns the events of a Claude Managed Agents session as a stream of server-sent events (SSE). It is read with a GET request that includes the beta header `anthropic-beta: managed-agents-2026-04-01`. With cURL the request uses the `-N` flag, and `$SESSION_ID` holds the session's ID, a value like `sesn_abc123`.

```bash
HEADERS=(
  -H "Content-Type: application/json"
  -H "x-api-key: $ANTHROPIC_API_KEY"
  -H "anthropic-version: 2026-10-21"
  -H "anthropic-beta: managed-agents-2026-04-01"
)

curl -N https://api.anthropic.com/v1/sessions/$SESSION_ID/events/stream \
  "${HEADERS[@]}"
```